**Which document formats have tooling ready in Claude's sandbox?**

Spreadsheets are served by openpyxl, xlsxwriter and xlrd, Word documents by python-docx, presentations by python-pptx, images by pillow and columnar data by pyarrow. PDFs have the widest choice: pdfplumber, tabula-py, pypdf, pypdfium2, pdf2image, pdfkit, Img2pdf and reportlab[pycairo]. All of them are pre-installed in the Python environment of the Claude API code execution tool, where nothing further can be downloaded.